**What to send back when all grant checks pass**

Your token endpoint has verified the JWT that Anthropic posted on behalf of a Claude Managed Agents agent, and every check came out clean. The reply is a JSON object with a bearer token, its expiry and its scope, and without any refresh token:

```json
{"access_token": "eyJhbGciOiJSUzI1NiIs...", "token_type": "Bearer", "expires_in": 300, "scope": "tickets:read"}
```

That object is the successful token response to a workload authorization grant, a beta capability that is available by request.